**I archived a worktree session and my .env is gone. How?**

*I had a worktree session in the Claude Desktop Code tab with everything committed. After archiving it, the `.env` I'd edited in there is missing. Bug?*

That's expected behavior. A worktree is the isolated copy of your Git project that the session ran in, and archiving the session can lose work stored there. Files that Git ignores, `.env` being the usual example, don't count as changes, so Claude Desktop can delete the worktree with those files still inside it. For future sessions, copy any ignored files you need to a folder outside the worktree before the session is archived.